### Writing an error handler: what does a missing-scope response from the Compliance API look like?

Expect a 403 whose error type is `permission_error`. Listing chats with a Console Admin API key returns this body:

```json
{
  "error": {
    "type": "permission_error",
    "message": "Missing required scopes. Got: ['api:admin', 'read:compliance_activities'] Needed one of: ['read:compliance_user_data', 'read:org_audit']"
  }
}
```

The message holds two lists. `Got` shows the scopes on the key that made the call, here `api:admin` and `read:compliance_activities`. `Needed one of` shows the scopes the endpoint accepts, here `read:compliance_user_data` or `read:org_audit`. Logging the whole message lets whoever is debugging see both lists together. For chats, the remedy is a Compliance Access Key created in claude.ai with `read:compliance_user_data`.